The JWKS (JSON Web Key Set) of your identity provider supplies the keys that a Claude Platform OAuth (beta) client assertion refers to, and three rules apply. The assertion header's key ID, `kid`, must name a key in the set. When the named key declares an `alg`, the assertion must have been signed with that algorithm. Every signing key in the set needs its own `kid` as well, since a single key lacking one renders the entire set unusable.